Tunde, a platform engineer, is reviewing a proposal to connect an application to a tool-providing program. He worries about being locked into one kind of connection, because some teams will run everything on one machine while others will reach the tools across a network. The Model Context Protocol (MCP) suits both cases because it is transport agnostic. That term means the MCP client (the part of the application that talks to tool providers) and the MCP server (the program that provides the tools) can communicate over different protocols depending on the setup. A team running both locally can use standard input/output, the most common arrangement. A team that needs a network connection can use HTTP, WebSockets or various other network protocols. Tunde can let each deployment's setup determine the transport.